**Similar names, different effects: message-adding methods on the Claude SDK tool runners**

The tool runner (beta) is the SDK helper that calls the Claude API, executes your tool functions, returns their results to Claude and repeats. Each iteration yields the assistant message before the tools run. In some SDKs that gap allows a *take-over*: you deny a call by sending the assistant message and a `tool_result` for every call yourself. Four SDKs have methods with near-identical names, and only two of them can deny anything.

TypeScript's method works as a take-over:

```typescript
runner.pushMessages(
  { role: "assistant", content: message.content },
  { role: "user", content: toolResults }
)
```

PHP's has the same two-turn shape:

```php
$runner->pushMessages(
    ['role' => 'assistant', 'content' => $message->content],
    ['role' => 'user', 'content' => $toolResults]
);
```

Both carry one condition. The results must answer every call in the message. If only the assistant turn goes in, the tools execute as usual.

C# spells its method `runner.PushMessages(...)`, one capital letter away from TypeScript, yet the function runs after it. A C# developer who wants to refuse a call puts the check inside `Run` and returns a "user declined" result from there.

Go's `AppendMessages` does not take over at all, and Go has no other method that does. The check belongs in the tool's handler.

A gate inside the tool's own function works in every SDK that has a runner, so it is also open to TypeScript and PHP code. Code that does take over from the loop should limit the number of turns.